**What happens when the Foundry key variable is absent**

Leaving `ANTHROPIC_FOUNDRY_API_KEY` unset makes a self-hosted Claude Managed Agents server request a token for its Microsoft Foundry calls. The token can be for a workload identity on Azure Kubernetes Service, a managed identity, or a service principal configured with `AZURE_CLIENT_ID`, `AZURE_CLIENT_SECRET`, and `AZURE_TENANT_ID`. Assign that identity an Azure role on the Foundry resource allowing it to call the model deployments. This is the Microsoft Entra ID method of authentication.